**Q: Are there kinds of cases where a clinic maybe shouldn't use Claude for Law School Clinics at all?**

Possibly, and the README of Anthropic's plugin leaves that decision to the clinic. It flags several practice areas as involving heightened confidentiality that requires additional safeguards: immigration, criminal defense, domestic violence, and some family and civil rights matters. Before using the plugin with real client matters, a clinic should confirm with its supervising attorney and the school's IT / ethics office whether any of its practice areas fall into this group. It should then decide whether the plugin is appropriate for those case types at all.